**Claude Mythos Preview and advisor support on Anthropic-managed Google Cloud**

Versions 5.2, 5.1 and 5 of both Claude Fable and Claude Mythos are covered on Claude Models on Google Cloud (Anthropic managed), while Claude Mythos Preview is not listed there, although the Claude API does list it. This coverage describes the advisor tool, a beta feature used through the Messages API on that platform, in which the model performing a task (the executor) consults a stronger model (the advisor) for a plan or course correction.